# Questions and answers: brief signature failures after a key change

These answers concern Workload Identity Federation on Claude Platform, in which `POST /v1/oauth/token` accepts a JWT from your identity provider and returns a short-lived Anthropic token.

**Our exchanges failed for under a minute and then recovered. What could cause that?**
A signing key rotation is one explanation. When the issuer's `jwks.type` is `discovery` or `explicit_url`, Anthropic keeps a cached copy of the JWKS, the issuer's public key set. If the provider rotates its key and signs with it at once, exchanges can fail for as long as 1 minute while the cache catches up.

**Why did our logs not name the cause?**
Denied assertions get a `401` `authentication_error` that always reads `Authentication failed`. The failing validation step appears on the Claude Console's authentication history page, https://platform.claude.com/keys/workload-identity?tab=history, next to the issuer, rule and claims involved.

**How is the gap prevented?**
Publish the new key 15 minutes or more before the first token is signed with it. The old key stays in the JWKS until the tokens signed by it have expired.

**Who needs to act on this?**
Teams that operate their own issuer should review their rotation policy. Examples include a SPIRE OIDC discovery provider, a self-managed Kubernetes cluster, and an Okta custom authorization server with a configured rotation schedule. Managed identity providers typically publish ahead on their own.

**Will an `inline` issuer also recover by itself?**
No. That mode has no automatic key refresh, so signature verification fails for all exchanges until the issuer configuration holds the new JWKS.